The Component View UI customization reference in the partner-built Zoom plugin for Claude gives specific handling for compliance or policy requests. Where the reason for removing Zoom Meeting SDK controls is such a requirement, with "prevent recording/screen capture" as its example, the reference says to treat the request as "not solvable purely via SDK UI". The plugin is found in the GitHub repository anthropics/knowledge-work-plugins.